**Every statement in my Claude Platform on AWS policies names a workspace ARN. Are there workspace actions where that's the wrong resource?**

Yes: `CreateWorkspace` and `ListWorkspaces`. Both are account-scoped operations, so putting a workspace ARN such as `arn:aws:aws-external-anthropic:us-west-2:123456789012:workspace/wrkspc_01AbCdEf23GhIj` in their `Resource` has no effect. They need `"*"`.

If you want to keep your other statements bound to one workspace, give these actions a statement of their own:

```json
{
  "Effect": "Allow",
  "Action": [
    "aws-external-anthropic:CreateWorkspace",
    "aws-external-anthropic:ListWorkspaces"
  ],
  "Resource": "*"
}
```

Drop `CreateWorkspace` from that list if the principal only has to enumerate workspaces.